# Four mistaken assumptions about Claude API errors in Java, PHP and Ruby

**"The overloaded class catches anything labeled overloaded."** Anthropic's SDKs choose a class from the HTTP status and the error code, never from the `error.type` field. `OverloadedException` (Java, PHP) and `OverloadedError` (Ruby) stand for status 529. When `overloaded_error` arrives on a 503, the response counts as a general 5xx and passes those handlers by.

**"The top-level class catches every failure."** That holds for `AnthropicException` in Java and `APIError` in Ruby. Both take in error responses, error events inside a stream, client timeouts and connection failures, a dropped stream included. PHP's `APIException` has one gap: a connection that drops after streaming has begun falls outside it.

**"A PHP stream that ended without an exception is complete."** If the server closes the connection partway through, the PHP stream stops and raises nothing. The application has to confirm that it received a `message_stop` event before treating the text as finished. A drop can also surface as the HTTP client's own exception. With Guzzle 7, a connection reset raises PHP's `\RuntimeException`, so a streaming handler needs both the event check and a catch for that exception.

**"Java needs one catch for responses and another for stream events."** `AnthropicServiceException` covers both kinds: every error response and every error event in a stream. `SseException` is the narrower choice, limited to stream error events, and it is useful when those events need their own treatment. In that case it goes first:

```java
try {
    streamReply(); // your own streaming call
} catch (SseException e) {
    // error event inside the stream
} catch (AnthropicServiceException e) {
    // error response
}
```